**Q: I do SEO for Shopify stores. Does Reversia touch the technical parts, or only visible copy like product text?**

It covers the technical parts as well. Anthropic's case study says that in Reversia, the Shopify translation platform, Claude also translates content types that often go unaddressed in localization. These are metafields and metaobjects (Shopify's structured data), SEO title tags, meta descriptions, hreflang attributes, canonical URLs and internal cross-language linking.

According to the case study, every URL is preserved so that shoppers experience identical navigation in any language. At the time it was written, Reversia used Claude Sonnet 4.6 as its primary translation model, with Claude Haiku 4.5 running a quality check before publication.